**Q: How often do elementary students have to write up their findings in science lessons made with `k12-lesson-plan-creation`, and what makes a write-up complete?**

For grades 3–5, writing in Claim-Evidence-Reasoning (CER) format is required in every lesson that involves investigation. The science reference of Anthropic's skill lists this among its non-negotiables for the band and gives the structured response its own 10-minute phase. A claim alone does not meet the bar. The student's response must include evidence from the investigation and reasoning that connects that evidence to a science idea. If either piece is missing, the reference says the response "is not complete."